**A plugin at the marketplace root and git submodules**

A plugin at the marketplace root, the directory that contains `.claude-plugin/`, can make Claude Code v2.1.295 or later fetch every git submodule in the repository. One reference is enough: as soon as any of the plugin's files refers to a path inside any submodule, all of them are fetched. If the repository has a large submodule that only your build uses, move the plugin into a subdirectory.